Two requirements can meet in one Claude Platform on AWS workspace: synchronous model calls must keep working, and its Zero Data Retention (ZDR) data must not persist on the server. Denying batch creation and file upload for just that workspace addresses this case. The Deny supplies no permissions itself and depends on a companion Allow policy, and any further file or batch action stays outside it until listed explicitly. Among the example IAM policies, this one is the feature lockdown for a ZDR-sensitive workspace.